**Indexing slide decks and diagrams for cited answers**

A knowledge base built from slide decks holds charts and diagrams as well as prose. When passing such material to Claude as citable search results, only the prose can go inside, because the Claude API's `search_result` block supports text content and no images or other media. With the Messages API, a chart can still reach Claude as a separate image block in the user message. It cannot be added beside search results in a `tool_result`, where all blocks must then be `search_result`.